An app that manages agent statuses in Zoom Contact Center needs a different granular OAuth scope for each kind of change. Creating a system status takes `contact_center:write:system_status:admin`, changing an existing one takes `contact_center:update:system_status:admin`, and removing one takes `contact_center:delete:system_status:admin`. Fetching a single status uses `contact_center:read:system_status:admin`. These four mappings appear in the Agent Statuses table of `granular-scopes.md`, a file in the Zoom plugin within anthropics/knowledge-work-plugins, and all of them are built on the resource `system_status`.